**`@beta_tool` (Anthropic Python SDK)**

`@beta_tool` is a decorator in the Anthropic Python SDK that builds a tool's schema from a Python function's signature and docstring. It is imported with `from anthropic import beta_tool`. The Claude Cookbook zoom-tool notebook uses it on its `zoom` function and describes each parameter under `Args:` in the docstring. A shortened version:

```python
from anthropic import beta_tool

@beta_tool
def zoom(x1: int, y1: int, x2: int, y2: int, image_index: int = 0) -> list:
    """Zoom into a rectangular region of an image to see it magnified.

    Args:
        x1: Left edge of the region in pixels (origin is the image's top-left corner).
        y1: Top edge of the region in pixels.
        x2: Right edge of the region in pixels (must be greater than x1).
        y2: Bottom edge of the region in pixels (must be greater than y1).
        image_index: Which image to zoom into (0 for the first image, 1 for the second).
    """
    ...
```